Usage-based Claude Enterprise plans meter each team member's usage and bill it to the organization at API rates. There is no token allowance to divide among the team. Because nothing is allocated in the first place, heavy usage by one person doesn't reduce what is available to anyone else.